**The same character, two different repairs**

A co-working space's booking agent has an `@` in the path of two addresses: the model endpoint and the login provider. The server fails to boot after an upgrade from 0.16.0, and the developer plans to escape the character in both places.

That works for only one of them. After an upgrade of self-hosted Claude Managed Agents from 0.16.0 or earlier, an `@` after the host keeps the server from starting, and the remedy depends on the setting:

- In the server's `ANTHROPIC_BASE_URL`, an AWS endpoint, or a credential profile's `base_url`, write the character as `%40`. A path such as `/team@bookings` becomes `/team%40bookings`.
- In an `issuer_url`, get an address without an `@` from the identity provider.

Since the second fix involves the provider, request it before the maintenance window.